No new set of method names has to be learned when switching to Anthropic's AWS-routed service. After the client exists, messages are sent with `client.messages.create(...)`, beta session calls go through `client.beta.sessions.*`, and the model is named with a bare ID such as `claude-opus-5-6`, just as with the first-party `Anthropic()` client. This holds for clients of Claude Platform on AWS, for example the Python SDK's `AnthropicAWS()`, subject to the platform's per-feature exceptions.